**A colleague told me Anthropic has a webinar where the manager of a huge sovereign wealth fund talks about rolling out AI, and that I can watch it on demand. Is that right?**

Yes. Anthropic lists an on-demand webinar titled "Transforming the world's largest sovereign wealth fund with Agentic AI: NBIM's journey with Anthropic and AWS." NBIM stands for Norges Bank Investment Management. According to Anthropic's description, NBIM shares its firsthand experience of deploying AI and measuring its impact, while Anthropic and AWS add technical insights. The listed speakers are Stian Kirkeberg and Regina Jarstein of NBIM, Ruben Falk of AWS, and Jonathan Pelosi and Tanveer Mittal of Anthropic.